**Which `content_scan` values deserve a human look? Just `fail`?**

Checking `fail` alone misses a lot. For a security inventory on the Claude Enterprise Plugins API, flag a plugin when its served version's scan result shows either of these:

- `content_scan.assessment` is `warn`, `fail` or `unknown`.
- `content_scan.status` is `errored`. Such a scan has no `assessment`. A `null` `reason` remains for as long as the compliance configuration that prevented the scan is in place, so the plugin is flagged on every run.

Think carefully before excluding `warn`. A failed scan that someone allowed in claude.ai can be reported as `completed` with `warn`, and nothing in the response distinguishes it from an ordinary warning. Leave `warn` out only if you accept every failed scan allowed there.